**When `gh` has a token but no access to github.com**

In Claude Code self-hosted environments, a public beta for Team and Enterprise plans, an operator may put a GitHub token into the session and still find that the GitHub CLI gets no access to github.com. Check whether the environment runs behind a self-hosted Agent Proxy. In that arrangement, github.com access for `gh` does not come from a session's `GH_TOKEN`, even though minting that variable per session is the usual method for an installed GitHub CLI.